**`ZoomVideoSDKErrors`: general codes (Zoom Video SDK for Linux)**

`ZoomVideoSDKErrors` is the result enum of the Zoom Video SDK for Linux, and every member name begins with `ZoomVideoSDKErrors_`. Its general codes, as listed in the Zoom plugin's API reference in anthropics/knowledge-work-plugins, run consecutively from `Success` at 0 to `Dont_Support_Feature` at 10, and then jump to `Unknown` at 100. The block below gives each name with its value.

```cpp
ZoomVideoSDKErrors_Success = 0,
ZoomVideoSDKErrors_Wrong_Usage = 1,
ZoomVideoSDKErrors_Internal_Error = 2,
ZoomVideoSDKErrors_Uninitialize = 3,
ZoomVideoSDKErrors_Memory_Error = 4,
ZoomVideoSDKErrors_Load_Module_Error = 5,
ZoomVideoSDKErrors_UnLoad_Module_Error = 6,
ZoomVideoSDKErrors_Invalid_Parameter = 7,
ZoomVideoSDKErrors_Call_Too_Frequently = 8,
ZoomVideoSDKErrors_No_Impl = 9,
ZoomVideoSDKErrors_Dont_Support_Feature = 10,
ZoomVideoSDKErrors_Unknown = 100,
```